A user of the finance plugin from Anthropic's knowledge-work-plugins repository is not limited to the MCP servers that come set up with it. The plugin groups tools into categories, such as data warehouse, email and chat, and CONNECTORS.md says that any MCP server belonging to the relevant category works. The condition is the category match, not a particular product. Specific servers are still configured ahead of time, and the file that holds this pre-configuration is `.mcp.json`.